**`processed_at` naming and unset values across SDKs**

`processed_at` appears on every event in a Claude Managed Agents (beta) session's history. Java and PHP call it `processedAt`, while C# and Go call it `ProcessedAt`. For a sent event that is still queued, the value is unset, which each language expresses its own way:

| Language | Unset value |
| --- | --- |
| Python, Rust | `None` |
| Ruby | `nil` |
| Java | `Optional.empty()` |
| Go | `time.Time{}` |
| Otherwise | `null` |